**What Claude sees of an MCP tool**

An MCP tool is a tool that an MCP server makes available for Claude to call. Claude can call it, but the code that runs behind it stays invisible to Claude. Three things are visible: the tool's name, its description, and its inputs, which are the values Claude supplies on each call. Working from those alone, Claude picks which tool to use for a request and decides what values to pass, such as which day and hour to give a meeting-room booking tool.